**Citations in a web search tool response**

Citations are part of what the Claude API returns when Claude uses its built-in web search tool. Each one includes the specific text that Claude used to support its answer, along with the URL of the page that the text came from. Because the supporting text and its URL are given together, the citation format makes clear which piece of information came from which of the sources Claude found.